**Q: I logged in to `ant` and have a saved profile, but it's being skipped. What outranks it?**

The Anthropic CLI takes the first credential source that matches, and the active or default profile on disk comes last. The order is:

1. `ANTHROPIC_API_KEY` or `--api-key-stdin`
2. `ANTHROPIC_AUTH_TOKEN` or `--auth-token-stdin`
3. The profile named by `--profile` or `ANTHROPIC_PROFILE`
4. Workload Identity Federation environment variables
5. Claude Models on Google Cloud (Anthropic managed) settings
6. Claude Platform on AWS settings
7. Microsoft Foundry settings (`ant` 2.6.0 or later)
8. Amazon Bedrock settings (`ant` 2.15.0 or later)
9. The active or default profile on disk

One exception applies from `ant` 2.17.0: the `--profile` flag overrides the `ANTHROPIC_API_KEY` and `ANTHROPIC_AUTH_TOKEN` environment variables.